Natural-language inference datasets famously leaked the label into the wording of one side of the pair, so a model that never saw the other side could score far above chance. Question length, keywords and the order of multiple-choice options can give answers away similarly. A no-op or majority-class baseline exposes the problem, since a score well above chance means the shortcut accounts for part of what is measured. The eval-audit-and-sweep skill in `anthropics/cwc-workshops` covers this under its "No annotation artifacts" check.